**If I keep a managed settings file on our laptops next to the Enterprise Admin Console, I can still control added directories and `claudeMdExcludes` for Claude Code, right?**

That assumption doesn't hold. When Claude Code in the terminal or in VS Code is managed from the Enterprise Admin Console, the developer's own settings decide both added directories and `claudeMdExcludes`. The console can't set them, and keeping managed settings (a `managed-settings.json` file, MDM profile, or registry policy) on the computer doesn't bring that control back. Look for these two items in your existing managed settings before you remove them, and tell developers that they set these values themselves from now on.